**Self-test: locations in Claude API citations**

When citations are enabled on a document in the Claude Messages API, Claude's answer includes citation objects that point to supporting passages. Try each question before reading its answer.

**1. A citation has `"type": "page_location"`. What kind of document produced it?**
A PDF. The API extracts the text of a PDF, divides it into sentences, and reports locations as page numbers. The object carries `cited_text`, `document_index`, `document_title`, `start_page_number` and `end_page_number`.

**2. `start_page_number` is 4 and `end_page_number` is 5. Which pages are cited?**
Only page 4. Page numbering begins at 1 and the end value is exclusive. By the same rule, a passage on the first page appears as start 1, end 2.

**3. Which citation type comes from a plain text document, and where does counting begin?**
The type is `char_location`, and counting begins at 0. Alongside `cited_text`, `document_index` and `document_title`, it has `start_char_index` and an exclusive `end_char_index`. Values of 0 and 50 cover characters 0 through 49.

**4. Who decides the chunk boundaries for an essay sent as plain text?**
The API does, by chunking the text into sentences automatically. Simple text and prose are the intended use of this type.

**5. A checklist should be cited item by item. Which document type fits?**
Custom content. It is meant for lists, transcripts, special formatting and finer-grained citations. Plain text and PDF are split by sentence, whereas custom content gets no additional chunking, and its citations use block indices counted from 0.

**6. Does a long quotation in `cited_text` raise the output token count?**
No. For both `char_location` and `page_location` citations, `cited_text` is excluded from output tokens.